**Evaluating shortened replies in a multi-turn agent**

Shortening replies is an output-token change for a multi-turn agent on the Claude API: fewer tokens mean less time to finish each reply. It also alters what the user sees, and what the user sees can alter what happens next in the conversation. For that reason the effect has to be measured on an eval whose user turns respond to the agent's replies. An eval that replays the same user messages whatever the agent said can't show this effect.